**A runaway loop kept working past the limit**

Overnight, a bug made a crossword generator regenerate the same clues again and again. Its developer had set a $200 monthly ceiling and expected calls to fail at exactly that amount, yet the logs show successful responses well beyond it.

This is expected on Claude Models on Google Cloud (Anthropic managed). Recent usage can need a few hours before it counts, so neither a usage tier's monthly spend cap nor a self-set spend limit cuts traffic off at once. Requests may go on succeeding for a while, and the customer is charged for them.

The amount compared with the cap or limit is calculated at list prices, before discounts, so an organization with a discount should express its limit in list-price terms. Because of the delay, the developer should also set the limit below the most the project can afford.